**How strict can my schema validation be for Inference hooks content blocks?**

*I've shipped plenty of webhooks and normally validate everything hard.*

Looser than your habit. In frames sent to a Claude Enterprise organization's AI security server, only these fields are never `null` for an unknown value: `type`, a `text` block's `text`, and a `tool_result` block's `content` and `is_error`. Fields such as `tool_name`, `file_name`, and `size_bytes` can be `null`. `tool_info` works differently: it is present only on tool call frames and is omitted elsewhere, never `null`.

A block with a `type` you don't recognize is a forward-compatible addition that guarantees only `type`. Your policy may inspect whatever other fields it has, but the unfamiliar type must not cause your server to reject the request.